To get from a matching embedding back to the chunk's text and its parent document, the September 2024 Claude Cookbook guide to Contextual Retrieval records five fields for every chunk that it embeds: `doc_id`, `original_uuid`, `chunk_id`, `original_index` and `content`. The Python `VectorDB` class holds these records in `self.metadata` and includes the relevant one in each search result:

```python
result = {
    "metadata": self.metadata[idx],
    "similarity": float(similarities[idx]),
}
```